Enterprise Frontier Safeguards (EFS), when offered to your customers, changes the Access Transparency rules in one place: the organization that carries your customers' traffic. Access Transparency is the record you get when someone at Anthropic views your data. The different rules apply only in that organization, and this is so on Claude Platform, Claude Models on Google Cloud (Anthropic managed) and Claude Platform on AWS.